If a Claude Fable 5 agent has a `send_to_user` tool for verbatim mid-task messages yet almost never uses it, look at the system prompt. With only the definition present and no instruction, rare calls are what to expect from this model. The prompt should say that, between tool calls, a partial deliverable or a direct answer that must be read as written goes through the tool. Such an instruction is called elicitation language.